**Q: Since my contract PDF already lives in Claude's Files API, asking questions about it by ID shouldn't cost input tokens anymore, right? I already "paid" at upload.**

It works the other way around. File operations in the Claude Files API (upload, list and delete) are free, so the upload cost you nothing. The charge comes when the file is used: content that a Messages API request pulls in through `file_id` is billed as input tokens. Referencing a file by ID saves you from re-uploading it on each call, but the file's content still counts as input in the messages that use it. Budget for the requests that reference the PDF, and leave uploading, listing and deleting out of the estimate.